OpenTelemetry output from Claude Code changed across two consecutive changelog entries. Version 2.1.121 added `stop_reason`, `gen_ai.response.finish_reasons` and `user_system_prompt` to LLM request spans, with `user_system_prompt` gated behind `OTEL_LOG_USER_PROMPTS`. Version 2.1.122 made numeric attributes on `api_request` and `api_error` log events come out as numbers rather than strings, and it added a `claude_code.at_mention` log event for `@`-mention resolution.